**What's the real cutoff for getting my SEP into an MCP release?**

The cutoff is the soft freeze, 2.5 months before the Model Context Protocol (MCP) specification release. At that milestone Core Maintainer review closes and the scope of the release is fixed. A SEP (a proposal to change the MCP specification) that is included in the release must have Final status and be merged by then.

To see where a proposal ended up, look at what release managers publish at soft freeze: the frozen scope of the release and the list of deferred proposals.